**How much should the grader cost?**

Spending on an eval's judge model should follow two things: how often the eval runs and how subtle the criteria are. Criteria with enough nuance to slip past a weaker grader justify paying for `claude-opus-5-6`. A check wired into each pull request needs low cost and speed, which points to `claude-haiku-5-5`. Teams that want a balance between those ends can take `claude-sonnet-5-6`. Whether the Claude app is graded by comparing two outputs (pairwise) or by scoring a single output (pointwise) does not change these options.